# Decision Guide: Behavior That Changed Between Claude Code 1.0 Releases

Several Claude Code releases from 1.0.22 to 1.0.53 renamed, moved or removed existing behavior. Find the symptom below to identify the release responsible.

**If SDK code looks for `total_cost`,** use `total_cost_usd`, the name it received in 1.0.22. The TypeScript SDK (import `@anthropic-ai/claude-code`) and the Python SDK (`pip install claude-code-sdk`) were released in 1.0.23.

**If the `Proxy-Authorization` header is no longer being set,** check whether it relied on `ANTHROPIC_AUTH_TOKEN` or `apiKeyHelper`. Version 1.0.37 removed the ability to set the header by either route.

**If you want to skip the login selection screen,** the `forceLoginMethod` setting from 1.0.32 bypasses it.

**If Ctrl+Z suspends Claude Code instead of undoing your typing,** run `fg` to resume. Ctrl+Z and the vim `u` command were the original prompt input undo in 1.0.33. Version 1.0.44 reassigned Ctrl+Z to suspend and made Ctrl+U the undo key.

**If Ctrl+U does not undo either,** try Ctrl+_. Version 1.0.45 chose it to avoid breaking existing Ctrl+U behavior, and it matches the undo shortcut in zsh.

**If a custom slash command is not found under its short name,** include its subdirectory. Version 1.0.45 restored namespacing based on subdirectories, so the file `.claude/commands/frontend/component.md` became `/frontend:component`, not `/component`.

**If a file referenced with an @-mention is cut off at 100 lines,** the release to look for is 1.0.53, which updated truncation to 2000 lines.